Two colleagues at a city library were each handed an AI project and are unsure where to start. Rosa has to make the catalog and its lookup functions available to AI applications. Ahmed has to write a new reading-advice app that pulls in outside data and tools.

Both projects fit the Model Context Protocol (MCP), an open-source standard for connecting AI applications to external systems, but they sit on opposite sides of it. Developers build MCP servers to expose their data and tools, so Rosa should build a server for the catalog. Developers build MCP clients to develop applications that connect to MCP servers, so Ahmed should build a client. The deciding question is direction: offering data and tools calls for a server, and connecting to them calls for a client. Once both exist, Ahmed's app can connect to Rosa's server.